Claude Opus 5.6 (`claude-opus-5-6`) requires 30-day data retention. The exception is an organization that is eligible to use this model with zero data retention. When a Claude API request falls short of the requirement, the API answers with a 400 error. Anyone who uses zero data retention, or who works through a cloud platform, should first check Anthropic's model-specific data retention requirements.